**A snapshot and a JSON file named after your session**

Two files that begin with a Claude Code session ID can appear in `~/Desktop`, or in the home directory on a machine with no such folder. The one named `<session-id>-diagnostics.json` holds a breakdown of memory. The other, `<session-id>.heapsnapshot`, captures the JavaScript heap and must be kept to yourself. This pair is the output of the memory command `/heapdump`.